Marcus manages endpoints for a media company. He left several on/off options out of his Claude Code policy and now suspects that developers are switching them on to weaken the limits on Claude's shell commands.

Eight Bash sandboxing settings that loosen the sandbox are locked against developer changes by setting each one to `false` in managed settings, the policy his organization deploys. Marcus writes all of them explicitly:

```json
{
  "sandbox": {
    "enableWeakerNestedSandbox": false,
    "enableWeakerNetworkIsolation": false,
    "allowAppleEvents": false,
    "allowNestedUserNamespaces": false,
    "allowNewRepositories": false,
    "filesystem": { "disabled": false },
    "network": {
      "allowAllUnixSockets": false,
      "allowLocalBinding": false
    }
  }
}
```

With those values managed, the settings stay off even though developers can otherwise loosen sandboxing in `~/.claude/settings.json` or with the `--settings` flag. Anthropic's example sandboxing policy sets all eight keys to `false`.